AI Fluency for Scientists (beta) on Claude Academy has learners build three things as they go. One is a workspace where Claude already knows their research, so they can stop explaining it. Another is an agent that finds the new papers in their field and reports to them every week. The last is a five-task benchmark that shows whether a new model is better at their work.